**Q: How do I control which model people land on when they open something new in Claude Desktop? We're on Claude for government with our own tiers.**

Use the **Default model** setting on the self-managed seat tier, which is a tier your organization created and edits at **People > Tiers** in the organization admin portal. It sets the model that new chats, tasks, and Code sessions in Claude Desktop start on.

Two conditions matter. First, the default is chosen from the tier's allowed models, so the model you want must be in the tier's **Allowed models**. Second, the default applies to users who haven't picked a model or an effort level in the model picker. It is the starting point for people who haven't made their own selection.